The endpoint security lead at a design agency permits only approved programs to launch on staff Macs and Linux workstations. She is preparing a Claude Desktop rollout and wants staff to see sign-in prompts when they connect to the agency's render servers.

Starting with Claude Desktop 4.16336.0 on macOS and Linux, `ssh` shows its prompts for SSH remote sessions through a sign-in helper, a small program inside the app. Her application allowlist must let both Claude Desktop and `ssh` start that helper. The entry depends on the platform:

* **macOS**: allow `Claude.app/Contents/Helpers/claude-ssh-askpass`.
* **Linux**: allow `claude-ssh-askpass` in the `resources` folder of the app's installation.

If the helper is left off the list, the app can't ask users to trust a host key that isn't on record, and `ssh` refuses that host.